A DevOps engineer sets up an unattended overnight job to analyze a retailer's legacy order system, and in the morning the long step has not finished. She needs to know why and how to fix it.

Her script drives Anthropic's Code Modernization plugin through `claude -p`, a headless Claude Code session. The plugin's long steps run as background workflows, and a headless session stops waiting for background work after 10 minutes. The fix is one setting:

```
CLAUDE_CODE_PRINT_BG_WAIT_CEILING_MS=0
```

With it set, `extract-rules`, `harden` and the other fan-out steps (those that start many agents) can finish.

Her next question concerns steps that stop for someone's go-ahead. In a scripted run, a step's approval gate is answered by resuming the session with `--resume`.